The `description` field of a Claude API tool definition can do more than summarize the tool: it can state a precondition for calling it. In the Claude Cookbook "Tool choice" notebook (published May 15, 2024), the customer lookup tool `get_customer_info` ends its description with such a condition, and the chatbot's system prompt repeats the same rule. The Python definition reads:

```python
{
    "name": "get_customer_info",
    "description": "gets information on a customer based on the customer's username. Response includes email, username, and previous purchases. Only call this tool once a user has provided you with their username",
    "input_schema": {
        "type": "object",
        "properties": {
            "username": {
                "type": "string",
                "description": "The username of the user in question. ",
            },
        },
        "required": ["username"],
    },
}
```